An engineering manager watching costs is designing three Claude Code subagents, specialized Claude instances that run in parallel: a simple repetitive check, an everyday code review and an architecture overhaul. She asks whether all three need the same model. The model selection guide in the subagent templates reference of the claude-automation-recommender skill, part of Anthropic's claude-code-setup plugin, says haiku suits simple, repetitive checks; it is fast and cheap but less thorough. It names sonnet as the balanced choice for most review and analysis tasks and the recommended default. It reserves opus for complex migrations and architecture, describing it as thorough but slower and more expensive. By that guide, her check goes to haiku, her review to sonnet and her overhaul to opus.